**A plugin that lives in a subdirectory**

Before writing the `source` of a Claude Code marketplace entry for a plugin kept in a subdirectory, check which repository contains that subdirectory. If it is the same repository as the marketplace, write a relative path such as `./plugins/formatter`. If the subdirectory belongs to a different repository, the type to use is `git-subdir`, which takes the repository's `url` and a `path`.

```json
"source": { "source": "git-subdir", "url": "<other repository URL>", "path": "<subdirectory>" }
```